**Importing a previously summarized project chat**

A product-roadmap assistant saves chats that were condensed earlier by an explicit summarize request. Loading one into the new, faster mode, where the server keeps the history, returns a 400. The developer suspects a beta header that middleware adds to every call.

The header is harmless. Message threads, a Claude API Messages API beta (header `message-threads-2026-08-12`), still accept `compact-2026-09-04`, the beta header for compaction on demand. The feature itself is what they don't support. A request with `thread` gets a 400 error in two cases: it sets the `compaction` parameter, or it sends a `compaction` block that has a `signature`. Only compaction on demand adds a `signature`, and the saved chats contain such a block.

The middleware can stay as it is. Send the imported conversations, and any new on-demand compaction request, in full and without `thread`.